**I'm pretty new to Claude. I want to log the thinking text on Claude Opus 5.6 for debugging. Is turning on adaptive thinking enough to get it?**

It takes one more setting. Claude 4.7 and later models, which include Claude Opus 5.6, return empty thinking text by default. The text stays blank until you set `display` to `"summarized"`.

Any application that shows or records thinking text should therefore set `display` when it moves to one of these models on the Claude API. Even with that setting, adaptive thinking (`thinking.type` set to `"adaptive"`) means Claude Opus 5.6 thinks only when a request calls for it, so your logging code should also cope with responses that have no thinking block.